**Q: I asked Claude Code to "make the bundle smaller" and neither of us could really say when it was finished. What should I have written?**

Put a number on it. When the goal of a Claude Code prompt is performance or coverage, state the metric and the threshold so that completion is unambiguous:

```text
get the bundle size under 200KB and show me what you removed
```

Here the metric is bundle size and the threshold is 200KB, so the work is either done or it isn't. A latency goal can be phrased the same way, naming the measure and the value to reach:

```text
optimize the search query to bring p95 latency from 2s down to under 500ms
```

Replace the figures with the targets that matter in your project.